Microsoft Foundry (hosted on Azure) carries the shortest model list of any platform for keep-tail compaction, the Messages API beta that summarizes older turns and resends recent ones unchanged. Its seven entries are Claude Opus 5.5, Opus 5, Opus 4.8, Sonnet 5.6, Sonnet 5.5, Sonnet 5 and Haiku 5.5. The Fable and Mythos families are absent entirely. Claude Opus 5.6, Opus 4.7, Opus 4.6 and Sonnet 4.6, all listed for the feature on the Claude API, are left out too.